**Q: Am I right that once the Claude Code iMessage plugin is set up, I can test it just by texting myself, without adding my own number anywhere?**

Yes. With the iMessage plugin for Claude Code, an iMessage you send to yourself from any device reaches the assistant immediately, because self-chat always bypasses access control, the gate that otherwise blocks senders who haven't been allowlisted. Expect one more macOS dialog during that first test: the assistant's first outbound reply triggers an **Automation** permission prompt reading "Terminal wants to control Messages". Click OK to accept it. The plugin sends its replies by driving Messages.app through AppleScript.